An attorney who advises software companies is opening a file on a client's use of open source libraries and is unsure how to classify it or how much background to write. The `matter.md` template in the ip-legal plugin's matter-workspace skill, from Anthropic's claude-for-legal repository, answers both questions.

The matter type is picked from nine options: trademark clearance, trademark enforcement, DMCA, patent FTO (freedom to operate), patent infringement, IP clause review, OSS compliance, portfolio maintenance, or other. A one-line rationale goes with the choice, so here she would choose OSS compliance and say briefly why.

Key facts are kept to 2–5 sentences. They explain what the matter is about, who the stakeholders are, what is at stake, and what makes it different from the default posture, meaning the practice's usual way of handling such work.